# Worked example: two refused requests in the MCP Inspector web client

Suppose you are connected to a remote MCP server in the MCP Inspector's web client, holding a token that carries scopes A and B.

**First refusal: `403 insufficient_scope`.** You send a request that needs scope C. The connection stays up, and the Inspector starts step-up authorization, its response to a token that lacks a required scope. A dialog titled **Additional permissions required** lists the scopes, and you confirm with **Authorize**. The Inspector requests the union of what you held and what the request needs:

| | Scopes |
| - | - |
| Old token | A, B |
| Required by the request | C |
| New token | A, B, C |

The new token therefore covers everything the earlier one covered.

**Second refusal: `401`.** Later the token expires, or someone revokes it. Again the session is not dropped. The web client shows a **Re-authentication required** banner. The Inspector reads the server's `WWW-Authenticate` challenge and repeats the OAuth flow; a challenge using the `DPoP` scheme gets the same treatment as one using `Bearer`. The failed request is then retried. In the web client you are asked to retry the action, whereas the CLI repeats the refused request automatically.

**Variation: observing the raw `403`.** If your goal is to check that the server rejects under-scoped calls, use that server's **Insufficient-scope response** setting to switch step-up off. The first refusal above then appears as an error, with no permissions dialog. The step-up policy is a per-server value kept in the server's `oauth` block in the catalog file.